**Error statuses in the Claude Enterprise Admin API**

The Claude Enterprise Admin API (public beta, Enterprise plans with usage credits enabled) pairs each HTTP error status with an `error.type` value:

| Status | `error.type` | Meaning |
|---|---|---|
| 400 | `invalid_request_error` | Invalid input, unsupported parameter value, mismatched page cursor or unmet precondition |
| 401 | `authentication_error` | Missing `x-api-key` header |
| 403 | `permission_error` | Key lacks the required scope |
| 404 | `not_found_error` | Resource not found, or key unknown, expired or revoked |
| 429 | `rate_limit_error` | Rate limit exceeded |
| 500 | `api_error` | Internal error |